**Writing test fixtures for Computer Use on Claude Platform with `computer_toolset_20260801`. What do my mocked results and setup need to reflect?**

Start with the results: with `computer_toolset_20260801`, results carry a `toolset_name`, so a fixture without it doesn't match the real shape. Then cover the three elements involved in setting up the toolset, which are configs, member tools and batch actions. A test suite that exercises only one of them leaves the others unchecked. If your fixtures were originally written for `computer_20251124`, don't reuse them blindly. Migration steps from that version to the toolset are documented, and the Computer Use documentation also has an API support section to check for your setup.